**Practice Interface of the Debate Practice Simulator**

The Practice Interface is the phase of the Claude Academy example Debate Practice Simulator, a React artifact built by Claude, in which the user answers the opponent's challenges. It includes a performance dashboard that tracks strong arguments, weak responses and dodged questions. Claude evaluates the user's logic, evidence and rhetoric in real time. Adaptive difficulty presses harder on dodges and acknowledges strong points.